Giving experts more of their working day for clients, by handing more document processing to Claude, was the stated reason for one private markets fund administrator's adoption of AI. That company is Alter Domus. Anthropic's case study about it names AWS as the partner and describes the company's AI platform as one built on Claude and running on Amazon Bedrock.